`base64.standard_b64encode` prepares a PDF for a Claude API citations request in Python: it encodes the file's bytes, and `.decode()` turns the result into a string. That string becomes `data` in a `document` block's source, with type `base64` and media type `application/pdf`. The block, with citations enabled, is passed to `client.messages.create`.

```python
import base64
import pathlib
import anthropic

client = anthropic.Anthropic()

pdf_base64 = base64.standard_b64encode(
    pathlib.Path("/path/to/document.pdf").read_bytes()
).decode()

response = client.messages.create(
    model="claude-opus-5-6",
    max_tokens=1024,
    messages=[
        {
            "role": "user",
            "content": [
                {
                    "type": "document",
                    "source": {
                        "type": "base64",
                        "media_type": "application/pdf",
                        "data": pdf_base64,
                    },
                    "citations": {"enabled": True},
                },
                {"type": "text", "text": "Summarize this document."},
            ],
        }
    ],
)
print(response)
```